**Q: What do I get from the lite eval report in the claude-api skill? Can I read the conversations in it?**

Not inline. `build-report-lite.mjs` is always extracted with the claude-api skill, and it produces a single static `report.html`. That page holds the per-variant summary, a sortable per-case table (primary metric per variant, split, tags and prompt), and a link to each trace file, which is the per-case transcript. You follow those links to read what your Claude app did, since the lite report inlines no transcripts. It has no charts either. Click-through transcripts and trend charts belong to the full viewer, `build-report.mjs`, which is usually absent.